**Q: New to this. Can the chief of staff agent from the Claude Cookbook write differently depending on who will read the answer, say a CEO?**

Yes, through custom output styles, which let the agent adapt its communication style for different audiences and stakeholders. In this notebook, built on the Python Claude Agent SDK, the styles are defined in the `chief_of_staff_agent/.claude/output-styles` directory, and you select one by name with the `output_style` parameter of `send_query()`, the notebook's wrapper function for the agent loop. The final demo picks the style called `executive`:

```python
from chief_of_staff_agent.agent import send_query

result, messages = await send_query(
    "/budget-impact hiring 3 senior engineers. Save your insights by updating the 'hiring_decision.md' file in /output_reports or creating a new file there",
    output_style="executive",
)
```

`executive` is a custom style defined in that directory as part of the project.